A machine learning engineer building a demand forecast for a bakery chain keeps her training data in Oracle AI Data Platform (AIDP) Workbench. She has heard of a Claude Code plugin that writes queries from plain English, and she asks whether it stops at tables or also reaches version control and model work.

The plugin is the Oracle AI Data Platform Workbench Engineer Agent, made by Oracle, and its scope goes beyond tables. After describing its SQL, pipeline and governance abilities, the marketplace listing adds "plus native Git, bundles, and MLOps/MLflow." MLOps is short for machine learning operations.

For her, that means three further areas sit within the same 37-skill agent that operates the Spark/Delta lakehouse: native Git, bundles, and MLOps/MLflow. She reaches them from Claude Code, with the plugin running via the official Oracle `aidp` CLI.